Two browser calls from Claude need two answers. If a Messages API response that uses the browser use tool contains `navigate` and `read_page` blocks, the next request's `user` message reports on both, matching each to its call's ID and echoing `"toolset_name": "browser"`. A message answering a single call looks like this:

```json
{
  "role": "user",
  "content": [
    {
      "type": "tool_result",
      "tool_use_id": "toolu_01NRLabsLyVHZPKxbKvkfSMn",
      "toolset_name": "browser",
      "content": [
        { "type": "text", "text": "Navigated to https://example.com/docs" }
      ]
    }
  ]
}
```

Each answer is a `tool_result` block, one for every `tool_use` block.